Moving Claude Enterprise spend limit code between languages mostly means respelling one beta accessor. Snake case appears in Python (`client.beta.organization.spend_limits`) and Rust (`client.beta().organization().spend_limits()`). Camel case appears in TypeScript (`client.beta.organization.spendLimits`), Java (`client.beta().organization().spendLimits()`) and PHP (`$client->beta->organization->spendLimits`). C# and Go share the capitalized form `client.Beta.Organization.SpendLimits`. From a terminal, the equivalent entry point is `ant beta:organization:spend-limits`. All of these lead to the Spend Limits API.